**`stop-hook-nudge.sh` and submodule commits**

`stop-hook-nudge.sh` is the reference Stop hook script for Claude Code self-hosted environments, a public beta for Team and Enterprise plans that runs cloud sessions on your own infrastructure. The script prompts Claude to commit and push before a session ends. For submodules, it looks only at which commit each one is on and ignores the files inside. When a submodule gains a new commit, Claude is prompted until the parent repository records that commit. An `ignore = all` entry for the submodule in `.gitmodules` doesn't suppress this prompt.